**All I get is "Can't move this design system." No reason given. Now what?**

The check card in standalone Claude Design (claude.ai/design) sometimes shows that message with no explanation. Start by clicking "Download design system" so you have a copy of its files, which matters because the standalone site closes on December 14, 2026. You can come back later and click "Check again" to see whether the result has changed. If the design system still can't move to Claude, contact support to report it.